**Leaving out thinking blocks (Claude API, preserved thinking)**

Leaving out thinking blocks is allowed in three patterns on models with preserved thinking, such as Claude Opus 5.6: omit the oldest, omit the newest, or omit all of them. Omitting blocks in between isn't safe, because each block records the one it was produced after, and a gap invalidates the blocks that follow. Claude loses whatever reasoning you omit. A block that has been left out should stay out on later requests.